Three engineers maintain a podcast-production tool in Rust, and the definition of its Claude agent is buried in startup code. Nobody can easily say who last changed the system prompt, and they want those changes reviewed the way other changes are.

For Managed Agents (beta), the recommended approach is to define agents and environments as version-controlled files and to sync them with the CLI command `ant apply`. The definitions then live in the repository with their history. Agents are persistent, so the application only needs to reference the agent by ID.

If the team must create these resources in code, the calls belong in a setup step, and the returned IDs should be stored. With the Anthropic Rust SDK, that means running these once, each with its own parameters:

```rust
let environment_id = client.beta().environments().create(environment_params).await?.id;
let agent_id = client.beta().agents().create(agent_params).await?.id;
```